Gareth supports a research lab and has been asked to list the claude.ai chats that a 14-person team created. He has their names on a roster but no identifiers, and he hopes to send everyone in one call.

The `user_ids[]` parameter of `GET /v1/compliance/apps/chats`, in the Claude API's compliance endpoints, filters to chats created by specific users. It takes at most 10 IDs per request, so 14 people need two requests. He enumerates the user IDs first, then filters:

```http
GET /v1/compliance/organizations/{org_uuid}/users
GET /v1/compliance/apps/chats?user_ids[]=<user_1>&user_ids[]=<user_2>
```

Omitting `user_ids[]` turns the call into an org-wide query. While it is present, `order_by=updated_at` is rejected, and any `updated_at.*` filter is deprecated and rejected after 2026-09-22, so Gareth uses `created_at.*` filters or none.